# The Design of Graphite Reviewer

Graphite Reviewer is the AI code reviewer of the developer platform Graphite. It is powered by Claude and examines pull requests, which are proposed changes to a codebase. Anthropic's customer case study on Graphite describes three features of its design.

**Decomposition and validation.** The architecture breaks complex code analysis into discrete steps, so that Claude works on one specific task at a time. Several validation layers, among them voting, chain of reasoning and self-critique, exist to ensure that only high-quality comments reach developers.

Graphite had already seen what inaccurate comments cost. When the company first explored AI review in early 2023, the models that it tried hallucinated, confidently reporting problems that were absent from the pull requests. Co-founder Tomas Reimers recalled: "When the bot generated incorrect but specific statements, people were frustrated."

**Scope.** Objective bugs are the target, and subjective suggestions are left aside. The issues that the reviewer addresses include:

- function parameter ordering errors
- copy-paste mistakes
- security vulnerabilities
- logic inconsistencies
- best practice violations

**Fix suggestions.** Once the system identifies an issue, it automatically generates a suggested fix. A developer can implement that fix with a single click, which reduces the time spent in the traditional fix-and-review cycle, where code is corrected and then reviewed again.